"Default effort" in Anthropic's model comparison table means the default of the `effort` parameter on the Claude API. If a model appears without a value there, it does not support the parameter. The values for Claude Sonnet 5 and the current lineup are:

| Model | Default effort |
| :---- | :---- |
| Claude Fable 5.2 | `high` |
| Claude Sonnet 5 | `high` |
| Claude Opus 5.6 | `medium` |
| Claude Sonnet 5.6 | `medium` |
| Claude Haiku 5.5 | `medium` |